Thinking blocks from Claude Fable 5.2, Claude Mythos 5.2, Opus 5.6, Sonnet 5.5+ and Claude Haiku 5.5 are subject to an account check in the Claude Messages API. Say one account produces a conversation and a second account resends it with those blocks included. If the second account's request has the beta header `thinking-binding-controls-2026-08-01`, the response's `input_transformations` array lists each affected block, and the `reason` it gives is `organization_binding_mismatch`.